Because requirements differ from one version of the Zoom Windows Meeting SDK to another, confirming which version a project uses is a recommended step when troubleshooting stalls. The recommendation comes from the Windows Meeting SDK troubleshooting checklist in the partner-built Zoom plugin, hosted in anthropics/knowledge-work-plugins on GitHub. That checklist was itself written against one specific release, Zoom Windows Meeting SDK v6.7.2.26830.